Going from a 10 kB webpage to a 100 kB documentation page raises the token count of a fetch about tenfold, from roughly 2,500 to roughly 25,000, and a 500 kB research paper PDF reaches around 125,000. Since Claude's web fetch tool is paid for through the tokens its content occupies in the context, one oversized document can be expensive. The safeguard against pulling such content in by accident is `max_content_tokens`, a limit chosen according to use case and budget.